The Claude re-ranker at Level 3 of the Claude Cookbook's retrieval augmented generation (RAG) guide (July 2024) reads summaries of the vector-search candidates and returns the index numbers of the top 3. In the recorded run, with Claude 3 Haiku generating and Claude 3.5 Sonnet judging, it often picked documents from far down the list. From sets of 20 candidates numbered 0 to 19, it chose `[1, 19, 10]` for one question and `[9, 5, 0]` for another.